**Q: For custom signaling in the Zoom Video SDK for Web, my plan is to call getCmdChannel() and register my listeners up front, before joining, so nothing gets missed. Sound good?**

Both parts of that plan need to change. The command channel, which provides custom signaling between participants, has a required setup order in the Zoom Video SDK for Web:

- The Web SDK uses `getCommandClient()`, not `getCmdChannel()`.
- `getCommandClient()` must be called after `client.join()`.
- Listeners must be registered after the join, not before it.

So join first, then get the command client, then register your listeners. The Zoom plugin's video-sdk/web skill, in Anthropic's knowledge-work-plugins repository, lists these rules under "Command Channel Setup Order" and links to `examples/command-channel.md`.